Access Transparency supplies a Claude Platform organization with a record whenever someone at Anthropic views its data. Each record is delivered as an `anthropic_access` event in the organization's Compliance API Activity Feed. The feature has boundaries: it does not cover every piece of data in an organization, so events exist only for access that falls within its stated coverage. Anthropic's automated safety monitoring, which checks prompts and responses for misuse with no person seeing the content, produces no `anthropic_access` event.